A below-level science student about whom no formative assessment data exists is assumed likely to hold a common misconception. Supports for that student move from structured observation prompts to a sentence support that surfaces the misconception and on to a CER (claim, evidence, reasoning) frame, under the warning "Do not pre-scaffold the explanation content." The primary scaffold is "I thought ____ but I observed ____", which the science reference of the `k12-lesson-differentiation` skill in anthropics/k12-teacher-skills calls the sensemaking conflict frame.